**Q: I'm writing a C++ Windows app on the Zoom Video SDK. Which object turns my camera on and off or switches to another camera?**

That is the video helper, `IZoomVideoSDKVideoHelper`. It is a singleton (one instance for the feature) that you obtain from the root SDK object with `sdk->getVideoHelper()`. The video-sdk skill of the partner-built Zoom plugin, in Anthropic's knowledge-work-plugins repository, shows three calls on it for starting video, stopping it and changing cameras:

```cpp
IZoomVideoSDKVideoHelper* videoHelper = sdk->getVideoHelper();
videoHelper->startVideo();
videoHelper->stopVideo();
videoHelper->switchCamera(deviceId);
```

Video events reach your code through the delegate, the class implementing `IZoomVideoSDKDelegate` that you register with the SDK. The callback that receives them is `onUserVideoStatusChanged`.